Priya manages events and has linked her Google Drive to Claude for Work so that Claude can read her planning documents. One answer about a venue schedule is wrong, and she wants to report it. She wonders whether her rating will carry the raw Drive files along with it.

Google Drive is an example of a connector, and feedback data sent through the thumbs up/down button does not include raw content from connectors. The same exclusion covers remote and local MCP servers.

There is one exception. Data may be included if it was directly copied into the conversation with Claude. Earlier in the chat, Priya pasted a paragraph from her vendor spreadsheet straight into a message. That pasted text may be part of the feedback, because Anthropic stores the entire related conversation, for up to 5 years, when the button is used.